**Q: A colleague told me that agent annotation and customer annotation are separate options when initializing the Zoom Cobrowse SDK. Is that true, and what else can be set at that point?**

Your colleague is right. The zoom-cobrowse-sdk skill in the partner-built Zoom plugin lists five initialization settings for the Zoom Cobrowse SDK, and two of them concern annotation: `allowAgentAnnotation` and `allowCustomerAnnotation`. The remaining three are `piiMask`, `remoteAssist` and `multiTabSessionPersistence`. The skill points to `piiMask` for hiding sensitive data from agents and to `remoteAssist` for letting agents control the customer's page. Its Settings Reference, `references/settings-reference.md`, is described as covering all initialization settings.